IdP-managed auth for Claude connectors, part of Enterprise-managed auth on Team and Enterprise plans, puts Claude in a relaying role: it passes along the authorization that the identity provider (IdP) issues. Access decisions, scoping and the data each connector can reach are governed by the identity provider's policies and the connected service's permissions, not by Anthropic. Third parties operate each connector and the identity provider under their own terms.